A 429 error on the download of Anthropic's zero data retention (ZDR) eligibility list means the organization passed its limit of five downloads a minute, and the fix is a 60-second wait. A 404 on that same download calls for finding the newest version again and using its ID. Two other codes apply both to the download and to the request that finds versions: 403 says the credential lacks the developer role or higher, and 503 says to try again. Both are Claude API requests under the `platform-efs-attestation-2026-11-05` beta.